**Tools in Brek - Hotel Wholesale Booking**

Brek - Hotel Wholesale Booking, a plugin for Claude for searching and comparing hotels with public and private wholesale rates, provides three tools. Its Claude marketplace listing names them as follows:

- `get_accommodation_details`
- `get_accommodation_offers`
- `search_accommodations`

Two of the names begin with `get_accommodation_`, while the third begins with `search_` and uses the plural "accommodations".